**`--agents` in Claude Code**

The `--agents` flag defines custom subagents dynamically from a JSON object passed on the command line. In the example, the object defines a subagent named `reviewer` with a `description` and a `prompt`:

```bash
claude --agents '{"reviewer":{"description":"Reviews code","prompt":"You are a code reviewer"}}'
```

When Claude Code runs with `--print` (the non-interactive mode, also `-p`), the value can instead be the path to a JSON file that holds the object. That file form requires Claude Code v2.1.281 or later.